**A tab in my test run pointed at a `file:` URL, and the whole path appeared in the conversation. Bug?**

That's expected. The browser toolset in the Python and TypeScript SDKs (beta) doesn't parse the URLs your driver writes. Tab URLs, download URLs and the URL returned by `navigate` reach Claude as your driver supplied them. A `file:` URL's path gets through, and so do a `data:` URL's contents and any username or password embedded in a URL.

The cleanup is limited to three steps: line breaks and other control characters become spaces, the ends are trimmed, and each URL is cut at 4,096 characters. Anything else you want removed has to be removed in your driver.